`Anthropic.Models.Beta.Messages` is the namespace that the Anthropic C# SDK uses for beta features of the Claude API, meaning anything behind an `anthropic-beta` header. It pairs with the client path `client.Beta.Messages.Create(...)`. Non-beta code uses `Anthropic.Models.Messages` with `client.Messages` instead. Each namespace defines its own `MessageCreateParams`, so the one to pick is the one that matches the client path being called. A beta request keeps the same overall shape as a non-beta request.

```csharp
using Anthropic.Models.Beta.Messages;   // pairs with client.Beta.Messages.Create(...)
```